`otlpContentCapture` ("Content capture", since 1.15962.0) is a managed-configuration key in Claude Desktop on 3P (third-party deployments) that lists the content categories sent unredacted to your OpenTelemetry collector. `userPrompts` covers what users type and also Claude's responses. `assistantResponses` covers Claude's responses. `toolDetails` is tool inputs, such as a web search query, and `toolContent` is tool outputs, such as page text. `rawApiBodies` is request and response bodies. What users type in a rating is always sent, regardless of the list.